When you size prompts and responses for the Claude API, three facts decide the budget: how large the context window is, how much output is allowed, and which tokenizer does the counting. A 1M token window that is already at its maximum by default, 128k max output tokens, and the tokenizer first introduced with Claude Opus 4.7 together describe both Claude Fable 5.2 and Claude Mythos 5.2.